**When a saved attachment stops resolving**

Months ago, a film production company's tool recorded the IDs that link its Claude configuration to each shoot's Slack channel. Some now come back `404`, though the IDs look fine.

In the Claude Tag API (beta, Claude Enterprise organizations only), those are Bundle target IDs (`btgt_`), used together with a Claude Tag Bundle ID (`capp_`). Either can cause the error.

A valid Bundle ID returns `404` if the Bundle doesn't exist or belongs to another organization. A well-formed request gets this `404` even if it has other errors, so further problems may show up only after the Bundle ID is corrected.

A valid Bundle target ID returns `404` if the target belongs to another Bundle, was detached, or names a channel or workspace that isn't set up in Claude Tag anymore. The developer should confirm the Bundle first and then check those three causes.